**Keeping, clearing or replacing an agent's lists for a session**

Three outcomes are possible for an agent's tools, skills or MCP servers when a Claude Managed Agents session is created (beta, `POST /v1/sessions`). Leaving the field out keeps what the agent has. Sending `[]` removes everything from that list for the session. Sending a filled array makes it the complete list, so existing entries that should stay must be included. These rules govern `tools`, `skills` and `mcp_servers` in the `agent_with_overrides` form of `agent`.

```json
{"type": "agent_with_overrides", "id": "AGENT_ID", "skills": [], "tools": []}
```

Here skills and tools are cleared, and MCP servers are kept.